# How to run upkeep after a model change

Anthropic's single-agent-loop-kit helps fold subagents into one agent, meaning that each subagent becomes a skill and tools in the main loop. Its Step 5, Upkeep, exists because a single agent that many teams add to needs a few habits to stay good. A model change is one of three triggers for the step; the others are the first fold and the completion of the plan. The tasks below are the parts of the step that concern removal.

1. **Rerun each skill's with-and-without test.** This test comes from step 3 of the kit and is kept for every skill. It is rerun at every model upgrade, and any skill that the model no longer needs is retired.
2. **Check cost and usage.** Run `/skill-doctor` to see what each skill costs in context and how often it is used. Remove the skills nobody loads.
3. **Shrink the system prompt.** Look for lines written for an older model, rules that contradict each other, and ordering rules between agents that no longer exist. Text that named a folded subagent is not on this list, because it was removed and scored during that subagent's fold.
4. **Gather the round into one change.** Editing the system prompt, removing a skill or rewriting a tool description alters what every task sees. One round of such edits therefore becomes a single change with its own variant, a version of the system that is scored on the eval.
5. **Compare and decide.** Hold a check-in on the size of the run before it starts, compare the variant with the last kept variant, and afterwards choose to keep, fix or revert.